Players of a sprawling strategy board game ask a rules assistant about cards whose effects collide, and Claude Opus 5.6 sometimes rules too quickly. The developer's plan is a text file of pep-talk sentences, graded from "take a moment" to "be extremely careful," to paste into the prompt.

Claude Platform already has that scale. With adaptive thinking, Claude judges per request whether to reason and how much, and effort is the main control over it. The levels are `low`, `medium`, `high`, `xhigh` and `max`. Effort is preferred to wording because its levels are calibrated, while prompts are sensitive to exact words.

The developer sets effort first. At `high`, Claude thinks on most requests that gain from it, and deeply on complex ones. No level guarantees a thinking block. Prompt guidance comes second, only if Claude still thinks too little or too much at the chosen level.